**Q: Same model for baseline and the changed version in the support-desk as-tool run? And what was the baseline command?**

Yes, it was the same model. The as-tool example run in `anthropics/single-agent-loop-kit` pinned `claude-opus-5` for every variant, meaning every named version of the app that was scored. The model name came from the `KIT_MODEL` setting, and it was also the model that the earlier probe ran on. The baseline was measured on 2026-10-09, from 13:25 to 13:42 UTC, at commit 0610370, with this command:

```
python3 evals/run_eval.py --variant baseline --reps 2
```

That ran two reps of every task in the eval, and it finished with 0 harness errors.